To be ready early, Sofia had her Windows meeting bot sign up for the presenter's screen the moment it joined a book club's call. The presenter opened slides five minutes later, and the bot collected no frames.

The Zoom plugin's Windows screen share capture guide, in the anthropics/knowledge-work-plugins repository, lists this among its common pitfalls. An app should subscribe to share raw data after sharing starts, not before, and it should make sure someone is actually sharing, or it will receive no share data. The guide's example follows both rules. It triggers capture from the share-started callback, and inside `startShareCapture()` it stops when `getSharingUserId()` returns 0, meaning nobody is sharing:

```cpp
unsigned int userId = getSharingUserId();
if (userId == 0) {
    std::cout << "No sharing user to subscribe to" << std::endl;
    return;
}
```